The region `us-east-2` is where you open **Event history** in AWS CloudTrail to review role activity for an Enterprise Frontier Safeguards S3 bucket on Claude Platform on AWS (beta). There you find the `AssumeRole` calls into the IAM roles that your setup created, each of which should come from the Anthropic AWS account named in your setup file. The bucket's own location makes no difference: open **Event history** in `us-east-2` even if the bucket lives in another region.